**Budgeting time for a binder campaign**

One working day in session plus one day of review is the estimate for a serious run against a team's own target. The trial on the public sample target is shorter: roughly an hour on a single local GPU, closer to two on a cluster because every step queues for scheduling. That session time already includes about one GPU-hour for controls and the held-out check. Reading, scoring and checking by hand add two to three hours, and the compute administrator's one-time tool install takes half a day to a day. These estimates are from Anthropic's Binder Gauntlet guide.